Tomas leads a small team building a language-tutoring desktop app, and two new hires keep bringing him the same few failures from the Zoom Video SDK for Windows. He wants a short list to pin in the team chat.

The common-issues guide for Video SDK on Windows, in the partner-built Zoom plugin (anthropics/knowledge-work-plugins), closes with four quick fixes:

1. If callbacks don't fire, add a message loop, since a missing Windows message loop is the likely cause.
2. For error 2, subscribe in `onUserVideoStatusChanged`. This code, `Internal_Error`, often means the video is not ready yet.
3. For error 8, `Call_Too_Frequently`, add `Sleep(200)` between calls.
4. For an abstract class error, implement all 80+ delegate methods, which are the callbacks of `IZoomVideoSDKDelegate`.

Tomas posts the four items so the new hires can match a symptom to its fix before asking him.